**Q: I've done code review for years and see two code-related templates in the Claude marketplace's Playground plugin. How do Diff Review and Code Map differ?**

They look at code at different scales. Diff Review is the template for line-by-line code review, and the Playground plugin's listing offers "create a diff review tool for my PR changes" as an example prompt. Code Map is the template for visualizing codebase relationships and data flow. Use the first when you want to go through changes one line at a time, and the second when you want to see how parts of a codebase relate and how data moves among them. Both are among the plugin's six built-in templates, and both produce a playground, which is an interactive explorer contained in a single HTML file.